Derek consults for several American clients, and each wants Claude to query Datadog from its channels. In Claude Tag's connector list he sees several entries with "US" in the name plus one with no suffix, and he wants to know which belongs to which client.

Each Datadog entry under **Organization settings > Claude Tag > Claude's connectors** maps to one Datadog site and API host. The US ones are:

- **Datadog**: US1, Datadog's default site, `api.datadoghq.com`
- **Datadog (US3)**: US3, `api.us3.datadoghq.com`
- **Datadog (US5)**: US5, `api.us5.datadoghq.com`
- **Datadog (US1-FED)**: US1-FED, `api.ddog-gov.com`

The unlabeled entry covers US1 only, and US1-FED has its own entry despite the similar name. Because a key only works against its own site's host, Derek confirms each client's Datadog site first and then selects the matching entry.